**Bootstrap server (Claude Desktop)**

A bootstrap server is an HTTPS endpoint that an organization hosts itself to configure Claude Desktop. It authenticates each user against the organization's identity provider and then returns that user's configuration as JSON. The keys in that JSON are Claude Desktop's managed-configuration keys. Because the server identifies the caller before it responds, different users can receive different settings from the same URL.